**Q: I want to try my stored Claude Managed Agents agent on another model. I take it I have to clone the agent or publish a new version?**

You don't. Create the session with the `agent_with_overrides` selector and add a `model`, as the road trip planner quickstart in anthropics/claude-quickstarts does:

```ts
client.beta.sessions.create({
  agent: { type: "agent_with_overrides", id: agentId, model: "claude-opus-5" },
  // ...
});
```

The override replaces the stored agent's model for that session only. The stored agent never changes, so no copy is made and no new version appears. `system`, `tools`, `mcp_servers` and `skills` can be overridden the same way. The quickstart's model picker uses this mechanism to rerun one stored planner agent on a different model.